**Q: Our document-tagging product has customers who pay for their own Claude usage through Linked billing. We're moving bulk imports to Message Batches. How should those requests be marked?**

Mark them as requests that your own organization pays for. Linked billing is the beta Claude Platform OAuth feature that charges a customer's Claude organization for usage in your product, and Message Batches can't bill a customer. Each request in the batch has two valid forms: set `bill_to` to `self`, or leave out the `billing_policy` field entirely. Either way, Anthropic bills your organization as usual.

One exception matters. If Anthropic has limited your organization to billing customers, paying for requests yourself isn't an option, and you can't use Message Batches.